**How Claude Duet keeps track of conversations and promises**

Much of a workday, in Anthropic's account, goes into keeping track of what is happening and communicating across different apps. Claude Duet, the company's proactive agent for work, is meant to share that load. "Proactive" here means that it acts without waiting for a request. The product runs on Claude Opus 5.5 by default.

One part of the job concerns what other people say. Claude Duet follows the connected chats and channels that a user belongs to and flags whatever is time-sensitive. A tag is not required: an item can be flagged even though nobody tagged the user in it.

A second part concerns what the user has said. Claude Duet keeps track of commitments, and Anthropic's example is an update promised to a manager. Beyond remembering the promise, the agent can write a draft of that update on its own initiative and present it for review. The user stays in control of what gets sent.

The agent also begins with background knowledge. It draws on four things already present in the user's Claude account, namely memory, skills, plugins, and connected apps, which gives it context on the person's work from the very first message.

Following a user's chats is distinct from being reachable through other platforms. When Anthropic announced on December 10, 2026 that Claude Duet had left research preview, it described the ability to email and message the agent on more of the platforms people use as something it was still working to add.